Malik, the controller at a plumbing supply distributor in Texas, answers for every entry in the company's books. An accounts clerk wants to let Claude sort transactions and handle bills, and Malik's first question is whether anything could be altered before someone approves it.

With the Intuit QuickBooks plugin in Claude, which categorizes transactions, reconciles accounts, and manages bills in QuickBooks, that depends on the settings. Anthropic's Claude changelog puts it this way: "You control when Claude asks before making changes in QuickBooks, and some settings let it make changes without asking." So the honest answer to Malik is yes, under some settings Claude can change QuickBooks with no request for approval. The choice belongs to the user. Because Malik wants approval first, he and the clerk should check which setting is in use and avoid those that let Claude make changes without asking.